**Claude Code always pulled all my submodules when cloning my marketplace. Now one comes up empty. Did something change?**

It did. Before v2.1.295, Claude Code fetched every git submodule of a plugin marketplace repository. Now the clone includes only the submodules that hold plugin files. For a plugin sitting at the marketplace root, Claude Code works out what's needed by reading the paths in the plugin's configuration and the text of its files.

A path that a script assembles while running is invisible to that check, so the submodule's directory is left empty after install. Spell out a path into the submodule somewhere Claude Code can read it, for example `${CLAUDE_PLUGIN_ROOT}/vendor/tool/run.sh` in a hook command, and every submodule gets fetched for that plugin.